**Our developers reach Claude Code through our cloud provider, but we'd like them to log in with our company identity provider. Is there something for that?**

The Claude apps gateway does this. It is a gateway that adds IdP (identity provider) sign-in in front of your cloud provider, and it is one of the deployment options for Claude Code. It can sit in front of the Anthropic API as well, so it also applies to organizations that connect to Anthropic directly.

Keep in mind that the Claude apps gateway is self-hosted, which means your organization runs it.